**I assume the initiating-coverage skill weights DCF, comps and precedent deals equally, a third each. Correct?**

No. The valuation-methodologies reference of the initiating-coverage skill, found in the equity-research plugin of Anthropic's anthropics/financial-services repository, gives each method a different typical range. Discounted cash flow (DCF) gets 40-60%; it captures fundamental value, but it assumes the projections are accurate. Trading comps, which value a company against similar public companies, get 25-40% and reflect current market sentiment. Precedent transactions, based on prices paid in M&A deals, get 15-25% because they are less relevant unless M&A is likely. These ranges are typical rather than fixed, and the reference lists grounds for adjusting them, such as confidence in the forecasts.